**Project tracking with @claude**

Project-tracking work with the @claude agent (Claude Tag) is split among three plugins, one for each tracker. Running a JQL search, creating or transitioning an issue, and handling comments and sprints belong to jira. Issues, projects, cycles and teams in Linear belong to linear. Listing, searching, creating and updating in Asana, across tasks, projects, sections and comments, belong to asana. Anthropic keeps all three in the claude-tag-plugins repository on GitHub.